**`/schedule` in the Claude Code CLI**

`/schedule` creates a cloud scheduled task (formerly a routine, in research preview) through conversation in a Claude Code CLI session. It also answers to the alias `/routines`. You can run it alone or pass a description:

```text
/schedule daily PR review at 9am
```

```text
/schedule clean up feature flag in one week
```

The first makes a recurring task and the second a one-off. Claude gathers the same information as the web dialog, then saves the task to your account. A reply that you need to authenticate, or that Claude can't connect to your remote claude.ai account, means nothing was created.